After an office manager left a small architecture practice, someone tidied up who receives billing mail for the firm's Claude organization. The managing partner worries that the cleanup removed everybody.

The Claude API's compliance activity feed records a `billing_emails_updated` activity when the organization's billing email recipients are updated:

```
GET /v1/compliance/activities?activity_types[]=billing_emails_updated
```

Three fields describe the setup. `to_email_count` is the number of "to" recipients, `cc_email_count` is the number of "cc" recipients, and the boolean `primary_email_set` says whether a primary billing email is configured. If the latest activity shows `primary_email_set` as `false` and both counts at `0`, the partner's worry is confirmed. These fields are counts and a flag, not addresses, and each one is optional and may be null, so a missing value should not be read as zero.